A developer for a public library's catalog assistant is building a rollback dropdown. When staff dislike how the agent has started tagging new books, they should be able to pick an earlier revision of the uploaded tagging rules. The dropdown needs something to fill it.

The tagging rules are a custom skill on Claude Platform, and its revisions are versions. The Skills API lists them with the List Versions operation, `GET /v1/skills/{id}/versions`. With the skill's ID filled in, the request reads:

```http
GET /v1/skills/skill_abc123/versions
```

The path ends at `versions`, with no version named. Adding one, as in `GET /v1/skills/{id}/versions/{version}`, turns the call into Get Version. A chosen revision can then be used in a Claude Managed Agents agent definition, where a skill reference's `version` field accepts a specific version number in place of `"latest"`.